**Q: If every row of my /claim-chart invalidity chart is filled in, I still shouldn't treat the patent as proven invalid. Is that how the skill sees it?**

Yes. The `/claim-chart` skill in Anthropic's claude-for-legal repository warns that "Prima facie in a chart is not proof at trial." Patent invalidity must be shown by clear and convincing evidence, and the skill cites *Microsoft Corp. v. i4i Ltd. P'ship*, 564 U.S. 91 (2011), for that burden. One of its patent-mode guardrails tells Claude to state the clear-and-convincing standard on the invalidity chart itself, so the burden is visible to whoever reads the mappings.